How you reach the site for linking cloud accounts to Anthropic depends on what you already have. No Anthropic organization at your company? Make a free portal account and choose **Company or organization**. Console access by way of Google Cloud or AWS? Go to the Grants or Programs page in the Claude Console and click **Open Verification Portal**. Everyone else signs in directly to the Verification Portal at https://portal.anthropic.com.